**Q: I wrote tool handlers in my MCP server. Isn't having the code there enough for clients to call them?**

Implementing them isn't sufficient; the server also has to declare them. In the Model Context Protocol (MCP), invoking a tool requires that the server declare tool capabilities.

This follows a general rule: any server feature you implement must be advertised in the server's capabilities, the list of supported features it declares to clients. Each capability unlocks particular protocol features, and it does so on a per-request basis. So when you add tool support, or any other server feature, update the capabilities the server advertises to match.